**Q: So confused. My MCP server connects fine from Claude Code, and `curl` gets a response too. Same URL in claude.ai gives "Couldn't reach the MCP server." If curl works, isn't the URL proven good?**

`curl` only proves the URL works from where you are sitting. The Claude Code CLI and `curl` both connect from your machine, whereas claude.ai connects from Anthropic's servers. If your hostname resolves to different addresses inside and outside your network, a setup called split-horizon DNS, claude.ai may be getting a private IP for it. Claude rejects any hostname that resolves to an address that isn't globally routable. Look it up from a machine outside your network to see the external answer:

```bash
dig +short your-server.example.com
```